**Q: With Zoho Books connected to Claude, I assume I can only ask about the current month's numbers. Right?**

No, you aren't limited to the current month. The Zoho Books plugin for Claude answers questions about your accounting data for any period, and it can compare figures across periods. Its Claude marketplace listing names five kinds of data you can ask about: invoices, customer payments, expenses, quotes and orders. You could, for example, ask for last quarter's expenses and then have Claude compare them with those of the quarter before.